**Troubleshooting: subagent savings on your invoice differ from Anthropic's figures**

**Symptom.** You gave a Claude Opus 5.5 orchestrator some Claude Haiku 5.5 subagents on Claude Managed Agents, and your spend did not fall the way Anthropic's coding benchmark did. In that benchmark, with both models at `medium` effort, an attempt went from $4.78 USD alone to $3.35 USD with subagents, or $3.27 USD when the orchestrator also had a 113-word delegation system prompt.

**Check what the price covers.** Those figures are token costs only, at list prices, with 5-minute prompt caching. Session runtime is not in them. Every request was priced on its own prompt length under long context pricing.

**Check for work outside the total.** The benchmark's agents used two custom tools instead of the platform's built-in ones: a shell and a file editor, run in a sandbox per attempt. Calls to them went through an additional safety check whose cost was omitted. Counting it, the saving with the delegation prompt is 27% (interval 25% to 30%) instead of 32%.

**Check thinking.** The evaluation sent no thinking option, so the default applied: thinking on, with the model deciding when to think.

**Check the orchestration.** The runs, dated October 21 to 23, 2026, used the `multiagent_20261001` type with a single predefined agent acting as subagent. Inline agents and dynamic workflows were off.

**Check the workload.** The benchmark has 134 repository coding tasks, each attempted five times in each of three runs and graded pass or fail by tests hidden from the agent.

**Check quality as well.** The cheaper attempts passed less often: 68.8% without the prompt and 67.9% with it, compared with 72.1% for Claude Opus 5.5 alone.